A tool that summarizes meeting transcripts keeps a hand-written table of how much text each Claude model can take in. The developer has to edit it whenever the team switches models, and would prefer that the code look the number up.

The Claude API PHP SDK can fetch a single model with `$client->models->retrieve($id)`. The returned model has a `maxInputTokens` property, and that value is the model's context window, expressed as a maximum number of input tokens.

```php
$model = $client->models->retrieve('claude-opus-5-6');
echo $model->maxInputTokens, "\n";
```

Because the tool already knows which model ID it is configured to use, it has no need to list all models and search through them. It can read `maxInputTokens` for that ID and use the figure to decide when a transcript must be split.